**`/feedback` disappeared from Code sessions after our admin changed something. Bug?**

More likely a setting. In Claude Desktop 20.3155.0 or later on third-party (3P), setting `disableNonessentialTelemetry` to `true`, the key that turns off product-usage analytics, also removes **Send feedback** and the `/feedback` command from Code sessions. Ask your administrator about that key. With a bootstrap server, it counts as `true` until the server's response sets it.

Even when **Send feedback** is available, it isn't a channel to Anthropic. It saves a report as a file and doesn't send that report to Anthropic.